**Q: Our people use Claude for Excel and Claude for Outlook as well as Claude Desktop. I set up the sensitivity label list on the Microsoft 365 connector in Claude Desktop. Does that one list take care of those products too?**

No, it doesn't reach them. The list you configured is the `sensitivityLabels` field on Claude Desktop's local Microsoft 365 connector, and it blocks items with listed Microsoft Purview labels when they're requested through that connector. It doesn't block content in Claude for Excel, PowerPoint, Word, and Outlook. A workbook that the local connector refuses to give to Claude isn't blocked by this list in Claude for Excel. For those products, see the separate guide "Block documents and email by sensitivity label."